**Q: Before I set anything up, what kinds of tools can I hook into Anthropic's Enterprise Search plugin? I'd like the whole list.**

There are seven connector categories in the Enterprise Search plugin from the anthropics/knowledge-work-plugins repository. Each has a placeholder, a `~~` name that the plugin's files use for whichever tool you connect in that category:

- Chat: `~~chat`
- Email: `~~email`
- Cloud storage: `~~cloud storage`
- Knowledge base: `~~knowledge base`
- Project tracker: `~~project tracker`
- CRM: `~~CRM`
- Office suite: `~~office suite`

According to the plugin's README, you can connect any combination of sources, and connecting more of them makes the answers more complete.